The quality checklist of the initiating-coverage skill in Anthropic's anthropics/financial-services repository lists six accuracy checks for an initiation report. The ticker symbol has no typos, and neither does the company name. All dates are accurate and all calculations verified. Charts match their text descriptions. All numbers are properly formatted, with $ signs, % signs and commas.